From about 90 days to under 30 minutes by email or fax: that was the change in claims dispute response time described by CEO Fred Turner in an Anthropic article dated November 10, 2026. He said most payers rely on mail-merged templates, which usually fail to explain what is going on, whereas his company sends each provider a letter written for the particular claim. The work is done by human-agent teams at the health insurer Curative.